**What counts as a "remote session" in the Compliance API?**

*Some of our people use Claude from Slack, and others run Cowork in the cloud. I can't tell if either one is retrievable.*

Both are. The Compliance API's remote session endpoints, which serve Claude Enterprise content, return three kinds of sessions:

- Cowork sessions that run in the cloud
- Claude Tag sessions started in Slack
- Sessions in the new projects experience

Authenticate with a Compliance Access Key carrying the `read:compliance_user_data` scope, the same key and scope used for sessions on users' machines. Cowork coverage is stable, while coverage of Claude Tag and of the new projects experience is in beta.